**We keep our Claude federation issuer's ID in a string and paste it into each rule. Any downside in Terraform?**

The downside shows up when things get destroyed. The Claude API won't archive a federation issuer or a service account as long as an unarchived federation rule points at it, so the rule has to go first. Referring to the resources gives Terraform that order; literal strings don't. In a configuration for Anthropic's Terraform provider, write both fields of `anthropic_federation_rule` as references:

```hcl
issuer_id = anthropic_federation_issuer.github.id
target = {
  service_account = { service_account_id = anthropic_service_account.ci.id }
}
```

With `issuer_id` and `target.service_account.service_account_id` wired this way, Terraform removes the rule before it touches the issuer or the service account.